The Quality Checks list in Step 5 (Concatenate Final Protocol) of the clinical-trial-protocol skill in anthropics/healthcare names what must be verified before finalizing. All three section files have to exist and be readable, and `protocol_complete.md` has to have been created successfully. The combined file must contain all 12 section headers, with no truncated content or missing sections. The metadata must be updated correctly, and the final summary must display all information. File size and line count are checked as well.